**Q: Ran the Claude Cookbook orchestrator-pattern notebook. Got an answer but no `[spawn]` lines. Problem?**

Yes. A run with no `[spawn]` lines in that notebook's output is one where the orchestrator, the frontier model in your Claude Managed Agents team, answered from its own knowledge without delegating to the cheap workers. You paid for a frontier round-trip and got nothing from the split. Workers appear as child threads of the session, so you can also check for them with the Python SDK's beta API:

```python
threads = list(client.beta.sessions.threads.list(session_id, betas=BETAS))
workers = [t for t in threads if t.parent_thread_id is not None]
```

Here `BETAS` is the notebook's list of beta flags. An empty `workers` list means the session has no worker threads.